A meeting-transcript search tool checks whether an archive will fit in a request by assuming 0.75 words per token, a rule written when it ran on Claude Opus 4.5. Before moving to Claude Opus 5.6, the developer should update that estimate, since the tokenizer, which splits text into tokens, changed with Claude Opus 4.7.

On the current tokenizer, 1M tokens is roughly 555k words or 2.5M Unicode characters. Models before Claude Opus 4.7, including Claude Opus 4.5, fit about 750k words in 1M tokens. Identical text therefore takes more tokens now. A 700k-word archive passes the old check for a 1M-token context window but exceeds what Claude Opus 5.6 can hold. The size check should use about 555k words, or 2.5M characters, per million tokens.